Birthday-card verses are short, so the developer of a greeting-card app filed a bug when her logs showed hundreds of output tokens for a few rhyming lines. She suspected a miscount and considered billing her customers by the length of the text instead.

Nothing was miscounted. Her requests used thinking, where Claude reasons before it replies, and `usage.output_tokens` in the Claude API response includes all of that reasoning. The number is what gets billed for the response, so it won't match the text on screen.

```json
{
  "usage": {
    "input_tokens": 64,
    "output_tokens": 505,
    "output_tokens_details": {
      "thinking_tokens": 163
    }
  }
}
```

For this response, 505 output tokens are billed. Her cost tracking should record `usage.output_tokens` rather than measure the visible verse, which leaves the thinking out.